**Q: I'm new to this. We just hired someone, and I'd like to bring her into our organization with a Claude API call. Which endpoint do I need?**

A: You want Create Invite, part of the Invites resource in the Claude API's organization endpoints. It is a POST request:

```
POST /v1/organizations/invites
```

Create Invite invites a user to join the organization by email, so your new colleague is identified by her email address. Pay attention to the HTTP method, because the same path serves a second purpose: a GET request to `/v1/organizations/invites` is List Invites, which lists the organization's invites. Only the POST version invites someone.